Grouping by well or sample location is the recommended way to arrange measurements when converting instrument data to Allotrope Simple Model (ASM) format, in place of putting every measurement into one document. To keep procedure metadata from going missing, every device setting should be extracted for each measurement. These two corrections are the guidance of instrument-data-to-allotrope, a skill in the bio-research plugin of Anthropic's knowledge-work-plugins repository, and both sit in its table of common mistakes to avoid.